**The `finally` block after the last retry**

The `finally` block of the sample Python async tool loop for the Claude Messages API runs when the loop stops, and it stops the work of every running call. A failed request can trigger it. The client retries up to 10 times:

```python
client = anthropic.Anthropic(max_retries=10)
```

Those retries usually take under a minute, or longer if the API says how long to wait. The loop ends if the last retry also fails, or if the error is one that the SDK doesn't retry.